# Writing in-product messages for linked billing refusals

Error banners should ask the customer for the action that fits the code. This guide covers three codes from linked billing, the Claude Platform OAuth beta feature that charges Claude API requests to a customer's linked organization. On `/v1/messages`, the code is in `error.details.error_code`.

**402 `linked_organization_spend_limit_reached`.** The response doesn't say which limit applies, so list all three checks and name who can act.

> Ask someone with the Admin or Billing role in your Claude organization to check your cap for this app (platform.claude.com/keys/linked-platforms), your monthly spend limit (platform.claude.com/spending/spend-limits), and your credits (platform.claude.com/spending/billing).

Avoid "your balance is zero." Some credits can't pay for these requests, so the balance may be above $0 USD.

**402 `linked_organization_billing_unavailable`, not streamed.** You can't tell whether Anthropic was unable to bill the organization from the start, as with a suspension, or whether the reply was cut midway. Cover both.

> Check your Claude account and billing status with Anthropic, and buy credits on your Billing page.

**403 `user_profile_not_billable`.** Rule out your own credential and authentication setting first. Then ask, since the organization's status is hidden from you.

> How does your organization pay for Claude API usage?

A customer must pay Anthropic directly. Some organizations billed through a cloud marketplace can link, yet every request billed to them is refused. A new organization without billing set up should buy credits, after which you resend.

**After a purchase.** Don't promise an instant fix. A purchase can take some time to apply, and either the spend limit 402 or that 403 can persist, so say "try again later."